Jonas publishes a linting plugin that sits at the root of his marketplace repository. Its script assembles a path at runtime to call a tool kept in a git submodule, a repository nested inside his own. It used to work, but users with fresh installs now find the tool's folder empty.

Claude Code changed how it clones marketplaces. Before v2.1.295 it fetched every submodule. It now fetches only the submodules that hold plugin files. For a plugin at the marketplace root, Claude Code makes that decision by reading the paths in the plugin's configuration and the text of the plugin's files. A path that a script builds while running is invisible to that check, so the submodule is skipped. Jonas needs to spell out a full path into the submodule somewhere Claude Code can read it, such as a hook command.